**Q: The legal-clinic setup offered to help me write a practice-area guide. If I say yes, does it start right away, and what happens if I put it off?**

It doesn't start right away. The cold-start interview skill in Anthropic's legal-clinic plugin tells Claude to finish the clinic profile first and not run `/legal-clinic:build-guide` inline. Your interest is noted and surfaced as a next step after the interview closes.

The guide takes 5-10 minutes to author and covers intake questions, per-document pedagogy overrides and review gates. You can also build it later. Until then, the skills use the pedagogy default you picked (Guide, Assist or Teach, which sets how much the skills do) and flag everything client-facing for your review.